At a fintech startup, staff use Claude Enterprise while developers work on the Claude Platform. Dmitri, the platform engineer, wants a record of sign-ins and settings changes, and he asks whether he can get that kind of data for both products.

He can, through the Claude Compliance API. Anthropic's Claude changelog says that the API gives programmatic access to activity events "across Claude Enterprise and the Claude Platform," and it lists three types: logins, admin actions and configuration changes. Sign-ins fall under logins, and settings changes fall under configuration changes.

Activity events are one of two kinds of data that the API offers. The other is conversation content (chats, uploaded files and projects), which comes from Claude Enterprise. Anthropic's 28 security and compliance integrations, some in preview or coming soon when announced, are built on this same API.